A warehouse developer's counting tool produces a bare number. He wants to hand that machine-readable value back along with the human-readable text, and he assumes he must wrap it in an object first.

No wrapper is needed in Model Context Protocol (MCP) sampling. `ToolResultContent`, the block that returns a tool's result to the assistant, has an optional `structuredContent` field that accepts any JSON value: an object, array, string, number, boolean or null.

```json
{
  "type": "tool_result",
  "toolUseId": "call_123",
  "content": [{ "type": "text", "text": "42 pallets in stock" }],
  "structuredContent": 42
}
```

One condition applies. If the tool defined a `Tool.outputSchema`, the value SHOULD conform to that schema, so he should check his tool's definition first. `ToolResultContent` is deprecated as of protocol version 2026-07-28 (SEP-2577) and stays in the specification for at least twelve months.